**Which Claude skill handles perturbation and chromatin accessibility data**

When the question is about perturbation analysis of single-cell data, the relevant model is contrastiveVI. When it is about chromatin accessibility, the choices are scBasset and PeakVI. Both kinds of analysis belong to the same skill for Claude, so a researcher installs it once in Claude Code or Claude.ai. Its name is the scVI-Tools skill bundle, and it is built on scvi-tools and the scVerse ecosystem.